**Looping over all our linked orgs to pull Security posture results, and partway through I start getting 429s. How do I know which limit I hit?**

Read `error.message`. The Compliance API's Security posture endpoint returns 429 `rate_limit_error` in two situations: the rate limit shared across the Compliance API is used up, or this endpoint's own limit, which is lower, is used up. The message states which one applies.

Because the endpoint-specific limit is the lower one, your loop can be throttled here while the shared limit still has room. Each call reads a single organization, so a loop makes one request per organization. Whichever limit you reached, wait for the time given in `retry-after` before sending the next request.